**Restating a `role: "system"` message after compaction**

A new `role: "system"` message restores an instruction or per-message effort level that on-demand compaction dropped. On-demand compaction is the Claude Messages API beta (header `compact-2026-09-04`) that replaces summarized messages, including mid-conversation system messages, with a signed `compaction` block. Send the restated system message right after your next new `user` turn. Leave it in your history from then on. When no earlier turns are kept, `messages` runs in this order: the block, the new `user` turn, then the system message.